Anthropic's webinar "How Anthropic's sales team run their week with Cowork" covers how to set up Claude Cowork for sales. The setup means wiring up three things: connectors, context and skills. With these in place, Claude knows the team's pipeline, its accounts and the report formats that its leadership expects. The webinar is available on demand.